The `model` query parameter on the Claude Rate Limits API organization endpoint, `/v1/organizations/rate_limits`, narrows the response to the single entry that contains a given model. It accepts any model ID or alias. In the Python SDK it is a keyword argument to `list()`, called with Admin API credentials. The call below returns the entry for Claude Opus 5.6.

```python
client = anthropic.Anthropic()

rate_limits = client.organization.rate_limits.list(model="claude-opus-5-6")

for entry in rate_limits:
    for limit in entry.limits:
        print(f"{limit.type}: {limit.value}")
```